**`limit` and `page` on List Events**

`limit` and `page` are the two optional pagination query parameters of List Events, the beta Claude API endpoint for Managed Agents sessions at `GET /v1/sessions/{session_id}/events`. `limit` is a number in int32 format with a maximum of 1000. `page` is a string holding an opaque pagination cursor, and its value comes from the `next_page` of a previous response.

```
GET /v1/sessions/{session_id}/events?limit=1000&page={next_page}
```